**Why earlier tool calls vanish after disconnecting in the MCP Inspector**

Disconnecting from an MCP server, or switching to a different one, erases the earlier tool calls in the MCP Inspector web client, because the record belongs to the session. While the session lasts, as many as 20 runs are retained for each tool, each labeled with how it ended, when it ran and how long it took. Opening one shows what arguments went out and the complete result envelope that came back. This record is the **History** panel, found under the form and result on the Tools tab.